Shortly after paying for a full year of Claude Pro, a novelist named Gareth realized he needed much more weekly capacity. He hesitates to upgrade because he fears the prepaid months will simply be lost.

There is a rule for this move. When someone goes from an annual Pro plan to the Claude Ultra plan, and the remaining balance on the annual Pro plan is greater than the Ultra plan price, they receive a credit to their account for the remaining balance. The credit is applied to future subscription costs.

One condition matters at checkout. To receive the credit, the billing address used to purchase Ultra must be the same as the billing address on the previous subscription. Gareth should compare his remaining Pro balance with the Ultra price, which is $200 per month on the web, and confirm that his billing address matches the one on his Pro plan.